Filling in a pitch deck template as it was designed, and not redesigning it, is the stated goal of the mapping guidance used by Anthropic's Pitch Agent plugin. The descriptions of slide types that come with that guidance are offered as common patterns and do not count as requirements. Both points are made in the Content Mapping Reference, stored as `reference/slide-templates.md` within the plugin's pitch-deck skill in the anthropics/financial-services repository on GitHub.